**Q: Links in an MCP app widget are just HTML, so `target="_blank"` or `window.open()` should work, shouldn't they?**

They won't. The widget runs in an iframe whose sandbox blocks both `window.open()` and `<a target="_blank">`. Any outbound navigation has to go through `app.openLink({ url })` on the `@modelcontextprotocol/ext-apps` `App`, which opens the URL in a new browser tab via the host. The `build-mcp-app` skill in Anthropic's `mcp-server-dev` plugin marks it as required.

```js
await app.openLink({ url: "https://example.com/cart" });
```

If your rendered HTML contains anchors, intercept the click, cancel the default behavior with `e.preventDefault()`, and hand the anchor's address to `openLink`:

```js
card.querySelector("a").addEventListener("click", (e) => {
  e.preventDefault();
  app.openLink({ url: e.currentTarget.href });
});
```